Anthropic's guide "Scaling agentic coding across your organization" recommends including the project's CLAUDE.md file in onboarding checklists. CLAUDE.md is the file that Claude Code automatically pulls into context when a new conversation starts. Reviewing and understanding it should be part of the developer onboarding process, the guide says, so that new team members understand both the codebase and how Claude Code should be used within the project.